**Choosing between the `scribe` skill and the endpoint inventory**

Questions about Zoom Scribe go to one of two places in the Zoom plugin, a partner-built Claude plugin in Anthropic's knowledge-work-plugins repository. When the question concerns a workflow, a webhook or which mode to select, the answer belongs to the plugin's `scribe` skill. When the goal is to discover which endpoints exist or to take inventory of them, the file to use is the "Zoom AI Services API" reference at `skills/rest-api/references/ai-services.md`.